**Use case registry rule in the ai-governance-legal cold-start interview**

The `cold-start-interview` skill in Anthropic's AI Governance plugin (`ai-governance-legal`, claude-for-legal repository) records a use case registry, which the plugin's triage skill uses to sort proposed AI uses into approved, conditional or not approved. Claude is instructed not to write that registry from generic positions. If the team has never formally approved or rejected a use case, Claude must say so in the plugin config with this marker:

```
[POSITIONS FROM INTERVIEW — these reflect stated preferences, not formally reviewed policy. Treat as starting points.]
```